"Doesn't Anthropic say anything about this?" asked the founder of a podcast-transcript search startup. Her engineer had wired the product to Claude on Amazon Bedrock through the `bedrock-runtime` endpoint (the `InvokeModel` and `Converse` APIs) and had sent her only AWS links when she asked what usage would cost. She wanted the model maker's own account as well.

Anthropic does provide one. Its pricing details that concern Claude on Bedrock appear in Anthropic's documentation under the heading "Cloud platform pricing". That material sits alongside two AWS references: the Amazon Bedrock pricing page (https://aws.amazon.com/bedrock/pricing/) and the Bedrock pricing guide in the AWS documentation (https://docs.aws.amazon.com/bedrock/latest/userguide/bedrock-pricing.html).

The engineer's reply therefore lists three places to read, two run by AWS and one, "Cloud platform pricing", written by Anthropic.